**Our Cloud Audit Logs capture Files API calls for Claude on Google Cloud. That covers everything, including what people do in the Console, doesn't it?**

Not necessarily. On Claude Models on Google Cloud (Anthropic managed), you audit Files API requests by turning on Data Access logs in Cloud Audit Logs, but those logs can miss actions taken in the Claude Console. To capture Console actions, turn on the Compliance API and use its Activity Feed, which records file uploads, content downloads and deletions only while the Compliance API is on.

Claude Platform on AWS has its own counterpart: turn on AWS CloudTrail data events to audit Files API requests there. On both platforms, the cloud provider's logging has to be switched on.